**Looking up a Plugin's version history or one version**

When you need one particular version of a Plugin, either by its ID or simply the newest one, the Claude API serves it at `GET /v1/organizations/plugins/{plugin_id}/versions/{version}`, which is Get Plugin Version. When you need the Plugin's history instead, drop the last path segment: `GET /v1/organizations/plugins/{plugin_id}/versions` returns the versions with the newest at the front, and it is named List Plugin Versions.